**Q: Isn't the Claude Console's test UI limited to a prompt box and a few settings? I want to try web search before writing any code.**

That picture is out of date. On August 18, 2026, Workbench in the Claude Console became playground, found at platform.claude.com/playground. Playground launched with support for every Messages API parameter, plus templates that demonstrate API features such as code execution and web search.

For your case, start from a template that shows web search and run it. Each run displays the full SDK request and the API response, so you can see what was sent and what came back before building the same call in your application.